# Reviewing what a scheduled task may do without asking

Checking the approvals behind a scheduled task in Claude Desktop on third-party (3P) takes more than one page. The plugin's page holds any **Allow for all tasks** approval for that plugin's own server, which can also answer a scheduled run. The approval for exchanging files with a managed MCP server, required from version 19.56994.0, is likewise absent from the task's page. The lasting approvals that the task's page does show, and lets the user remove, sit under **Always allowed**.